Before a hotel concierge bot continues, its developer likes to preview what each tool returned, so the loop requests the result on every single reply. That habit can trigger a room-service order from a broken turn. In the tool runner (beta), the SDK helper that executes tools for Claude, the Python method `generate_tool_call_response()` and its TypeScript counterpart `generateToolResponse()` run the turn's tool calls. They do so even when the turn ended with `schema_enforcement_failed`, the stop reason that models later than Claude 5.5 can return when output doesn't match your schema. Call the method only when the stop reason is `tool_use`. In Python, with a runner created for `claude-opus-5-6`:

```python
for message in runner:
    if message.stop_reason != "tool_use":
        continue
    tool_response = runner.generate_tool_call_response()
    print(tool_response)
```

Make the same check before running a tool call in your own code.